An in-house legal team using Anthropic's commercial-legal plugin (claude-for-legal repository) works purely from practice-level context, with no per-client separation switched on. Private-practice users get that separation enabled at cold-start, the interview the plugin runs on first use. It can also be enabled by hand, by changing the `## Matter workspaces` part of the practice-level CLAUDE.md. The feature in question is matter workspaces, and its default state is off.